CONTRIBUTING-skills.md, a template in Anthropic's single-agent-loop-kit repository, has two tool-shipping items about checks and approval:

```markdown
- [ ] Preconditions are checked inside the tool, and the failure message tells the agent
      what to do next.
- [ ] Tools that change something are marked, so they go through approval.
```

The tool itself is responsible for verifying its preconditions, and a failed check has to return guidance for the agent's next step. Marking is what routes a state-changing tool to approval.